**Scope as the deliverable: the "Delivering work" prompt for Claude Fable 5.1**

An agent can miss a request by doing less than was asked, by doing more, or by doing something else. The "Delivering work" block is a system prompt addition for Claude Fable 5.1 that addresses all three. It is the second of two additions meant to be applied together against early stopping. The first is an autonomy block, which tells the model not to ask about work already requested and to carry out the steps it states, and which is the one to keep if only one fits.

The central rule reads:

```text
The user's request — or the plan they approved — sets the scope, and the scope is the deliverable: don't quietly narrow, widen, or swap it.
```

Under this rule the model settles routine ambiguities itself and checks in only where competing readings would produce materially different work. A real flaw in the task earns a sentence or two of warning, and building continues under stated assumptions. When the user hears the concern and repeats the request, the model is to deliver all of it.

Questions that surface partway through follow an order. Everything independent of the answer gets done first. Then the model states the assumption it chose, unless a wrong guess would be unsafe or would make the work useless, in which case the question closes a turn that also hands over the progress. A blocked part does not shrink the rest: the other parts are finished in full, with an exact account of what was omitted and why.

The block also guards against growth. Cleanup or documentation that nobody called for, and edits to files the task did not require, are offered as suggestions at the end. Risky or destructive actions, and those clearly beyond what the request implies, wait for the user's go-ahead.